**Comparison: what leftover Claude API settings do to the SDK client and to `ant`**

A machine that once called the Claude API directly often keeps its old settings. Claude Models on Google Cloud (Anthropic managed) has no use for an API key among them, and the Claude Console offers no way to create keys for the Anthropic organization made during setup. The SDK client and the `ant` CLI treat the leftovers differently.

| Leftover setting | SDK client for this offering | `ant` CLI |
| --- | --- | --- |
| API key | `ANTHROPIC_API_KEY` is ignored | Must be unset |
| Authentication token | `ANTHROPIC_AUTH_TOKEN` is ignored | Must be unset |
| Base URL | `ANTHROPIC_BASE_URL` is ignored | Requests don't go to `ANTHROPIC_BASE_URL` or `--base-url` |

The CLI needs more cleanup than the table shows. A profile selected through `ANTHROPIC_PROFILE` or `--profile` has to go, and so do `ANTHROPIC_FEDERATION_RULE_ID`, `ANTHROPIC_ORGANIZATION_ID`, `ANTHROPIC_SERVICE_ACCOUNT_ID`, `ANTHROPIC_IDENTITY_TOKEN` and `ANTHROPIC_IDENTITY_TOKEN_FILE`. With a stray credential present, `ant` can use it in place of the Google Cloud settings, or it can fail, as happens with a nonexistent profile or an incomplete set of federation variables. If several credentials are set, a printed note says which one was chosen.

A stale `ANTHROPIC_WORKSPACE_ID` or `--workspace-id` causes a different problem. The CLI turns it into an `anthropic-workspace-id` header that these requests must not include. The correct settings are `--google-cloud-workspace-id` and `ANTHROPIC_GOOGLE_CLOUD_WORKSPACE_ID`.

Both tools can authenticate through Application Default Credentials (ADC). For `ant`, ADC is the only route: token providers, credentials objects and skipping authentication exist only in the SDK client. The SDK client has no credential variable of its own, so a key file path goes in ADC's `GOOGLE_APPLICATION_CREDENTIALS`.